**We have a Claude Console org and an admin key, so I assumed we could pull Claude Academy enrollments. Am I missing a permission?**

A permission won't fix it, because the organization type is the obstacle. The List Academy Enrollments endpoint (`GET /v1/organizations/academy/enrollments`) is available to Claude Enterprise organizations only. Claude Platform organizations, also called Claude Console organizations, don't have access to it. Organizations with HIPAA readiness enabled are excluded as well.

For a Claude Enterprise organization without HIPAA readiness enabled, the credential that the endpoint accepts is an Admin API key with the `read:academy` scope. When setting up a call from such an organization, confirm both parts: the key is an Admin API key, and it carries `read:academy`.